MIP labels is the short name for Microsoft Purview sensitivity labels. The Compliance API Activity Feed, which records authentication, chat, file, project, administrative, and platform activity across an organization, shows these labels for files that members upload. Uploads to a chat and uploads to a project are both covered. Calling the feed requires a key with the `read:compliance_activities` scope.